`read_console` and `read_network` are off by default in the Claude API's browser use tool and are switched on through `configs`:

```json
{
  "type": "browser_toolset_20260801",
  "configs": {
    "read_console": { "enabled": true },
    "read_network": { "enabled": true }
  }
}
```

They let Claude trace a faulty page to its cause, such as a script error behind a dead button or a failed request behind a spinner, without repeated screenshots. The page controls these entries, and they often hold secrets like tokens in request URLs. Redact credential-like values you don't want in Claude's context and truncate very long entries before returning them.